**AWS shop here. Which of the AWS routes to Claude handle tool search?**

*I can't tell whether it depends on the service or on the API call we make.*

On one route the API call matters. The tool search tool, Claude's on-demand loading of tool definitions, is available on Claude Platform on AWS and on Amazon Bedrock. For Amazon Bedrock (`bedrock-runtime`) there's a condition: send requests through the InvokeModel API, because tool search isn't available through the Converse API. Any `bedrock-runtime` code written against Converse needs to move to InvokeModel before it can use the feature.

Outside AWS, tool search also runs on the Claude API, on Microsoft Foundry, and on Claude Models on Google Cloud in both the Anthropic managed and Google managed versions.